Supply chain control, margin capture and strategic lock-in explain why one of a target's own customers or suppliers might acquire it by integrating vertically. A different motive, a tuck-in acquisition or filling a capability gap, applies to large companies assembling a platform in the space through M&A. The first group is labeled vertical integrators and the second platform builders. Both labels are strategic buyer categories in buyer-list, a skill in the Investment Banking plugin within anthropics/financial-services, Anthropic's GitHub repository.